Can a self-hosted Claude Managed Agents server receive model replies without streaming while it stays on a provider other than `gateway`? It can't. Streaming is what happens unless two conditions hold together: the provider is `gateway`, and that provider's `streaming` setting is off. Operators who need unstreamed replies must first move to that provider, after removing settings that it doesn't accept or the server won't start, and then set `inference.gateway.streaming` to `false`.